# Comparison: how `anthropic_beta_workspace` arguments respond to edits

Arguments of the `anthropic_beta_workspace` resource in the Anthropic Terraform provider (public beta) differ in what happens when you change or remove them.

| Argument | Edit | Result |
|---|---|---|
| `betas` | Change only this list | The resource updates in place. |
| `data_residency` | Remove it | The current value is kept. |
| `inference_data_privacy` | Remove a member or the whole block | The workspace keeps its values, and Terraform plans no change. |
| `external_key_id` | Change it once set | The plan fails. |
| `user_profile_id` | Change it once set | The plan fails. |

`betas` supplies values for the `anthropic-beta` header on top of the provider's own `betas`. When the API no longer accepts one of them, the fix is to correct the list and run `terraform apply -refresh=false`.

Omitting `data_residency` from the start differs from removing it later. When it is omitted, the defaults are `workspace_geo: "us"`, `allowed_inference_geos: "unrestricted"` and `default_inference_geo: "global"`. Removing it afterwards does not reset the workspace to those defaults.

`inference_data_privacy` decides where retained inference data and transcript copies go and whether Anthropic's human review applies. Terraform manages only the members of it that you set.

`external_key_id` (a customer-managed encryption key configuration) and `user_profile_id` (an attached user profile) are the strictest. Using a different value means creating a new workspace as another `anthropic_beta_workspace` resource and moving over to it. A value unknown until apply, such as the `id` of a resource that the same plan creates, passes the plan. If it then turns out to be different, the apply fails and the workspace stays as it is.